**`POST /v1/organizations/workspaces/{workspace_id}` for attaching a bucket**

This Admin API endpoint updates a workspace, and it attaches an activated Amazon S3 bucket for Enterprise Frontier Safeguards (beta). Set `inference_data_privacy.safeguards_storage`, the Claude Console's **Sealed Safety Data storage**, to type `external` with the bucket's ID. On success the bucket's status becomes `active`, although the attach doesn't take effect right away. Treat the organization tie from the first successful attach as permanent. In Python:

```python
import anthropic

client = anthropic.Anthropic()

workspace = client.beta.organization.workspaces.update(
    "wrkspc_01JwQvzr7rXLA5AGx3HKfFUJ",
    inference_data_privacy={
        "safeguards_storage": {
            "type": "external",
            "external_storage_id": "estrg_01SDCCSbTxrXDpWc1phhtcfK",
        },
        "human_review": {"type": "disabled"},
    },
    betas=["efs-2026-10-01"],
)
```